**The inference path behind a risk detection check**

Every risk detection check on a self-hosted Claude Managed Agents server depends on the server's inference provider. The server's inference credential must be able to call `claude-haiku-5-5`, and the provider's requirements must be met. Trouble on this path shows itself in three ways, depending on how far the check gets.

In the first, the check never begins because the server's setup stops it. One example is `inference.provider` set to `gateway`. The risk detection page then says "Last check couldn't start". On a server where an earlier check completed, the same cause produces **Failed** instead, and the tooltip on that label can say that the setup stopped the check. Either way, the reason is in the server log.

In the second, the check begins and fails, and a retry fails too. Lines with `call failed` in the server log include a `status` value, which is what the inference provider answered. That is the moment to verify the credential and the provider's requirements.

In the third, the check covers only part of the work. The page gives a count, for example **Last checked 6 of 9 sessions**, and doesn't identify the missing three. The server log does. Four strings lead to the lines that name them: `call failed`, `no usable reply`, `session not reviewed`, and `session left out`.

A gap isn't always an access problem. Sessions are left out when they're too large, and also when the check reached a limit. The trend carries the signal: a gap that grows suggests that the server might have lost access to the model.